**What should a CI gate for plugin evals look like?**

*We want our build to fail when a change makes our Claude Code plugin worse. What command do we put in the pipeline?*

Run the suite with a command like this, archive `results.json`, and fail the build on the exit code:

```bash
claude plugin eval . \
  --trust-plugin \
  --json results.json \
  --threshold 0.8 \
  --model claude-sonnet-5 \
  --judge-model claude-haiku-4-5 \
  --no-publish \
  --max-cost-usd 20
```

`--trust-plugin` skips the first-run trust prompt, and is meant for a plugin whose code and suite you'd run yourself. `--threshold 0.8` makes any case scoring below 0.8 exit 1. The two model options pin the agent under test and the judge so scores stay comparable over time. `--no-publish` keeps the HTML report local, and `--max-cost-usd 20` sets a ceiling on the list-price cost estimate.